# Comparison: a single ad job and an Advantage+ batch in the QuickDesign CLI

Smart Ad Creator, the `ad-creator` group of the QuickDesign CLI (`@quickdesign/cli`), runs ad work at two scales. A single job produces one concept; an Advantage+ batch fans out 16.

| | Single ad job | Advantage+ batch |
| --- | --- | --- |
| Start command | `generate` | `advantage-plus --product-url [--brand-kit] [--wait] [-o dir]` |
| Identifier | `<requestId>` | `<batchId>` |
| One-shot check | `status <requestId>` | `batch-status <batchId>` |
| Resume polling | `wait <requestId> [--timeout] [-o path]` | `batch-wait <batchId> [--timeout] [-o dir]` |
| Output option | a path | a directory |

When `advantage-plus` receives `-o <dir>`, every completed concept is written to `<dir>/<concept>.jpg`. Resuming with `batch-wait` likewise downloads all completed concepts to the chosen directory.

Batches belong with video generations among the slow jobs: the README puts both at commonly 5–15 minutes. Since the CLI is polling-only and has no inbound webhook, the README describes three ways to cope: block in the foreground, fire and forget and resume later, or background the command with `nohup` and follow its log, as in this video example:

```bash
nohup quickdesign video generate ... --wait -o ./out.mp4 > job.log 2>&1 &
tail -f job.log
```

In foreground mode, `--wait` with `-o` polls and downloads in one step. The default cap is 30 minutes for batches and upscales and 15 minutes for video, adjustable with `--timeout <ms>`.

Job state is kept in the BFF, QuickDesign's backend, in the `ugc_video_jobs` and `image_generation_jobs` tables, so a job may sit for hours before being picked up. The README also states that result URLs on R2 don't expire.